Secret rotation in the Claude Tag API replaces the secret of a bundle's credential, which is what lets Claude call a service without seeing that secret. The switch is not instant: Claude starts using the new secret within about a minute. For that reason, wait a few minutes before revoking the old secret at the service that issued it. The API is a beta feature for organizations on a Claude Enterprise plan.